**Unified Claude and customer-managed encryption keys**

Unified Claude works with customer-managed encryption keys, abbreviated CMEK, according to an entry in the Claude changelog on claude.com. CMEK means that the encryption keys are an organization's own. The changelog entry carried the headline "Unified Claude now works with your own encryption keys." The announcement has a condition attached: it is for eligible organizations that have set up CMEK.